**Q: Demand letters in Claude's Litigation Legal plugin: any checks before it drafts, and what do I get back?**

Demand letters are handled by the `demand-draft` tool in the Litigation Legal plugin. It drafts from a completed intake, so the intake comes first. The Claude marketplace listing describes the drafting as gated on a "privilege / FRE 408 / waiver / admission checklist," which is the set of checks you are asking about. Three things come with the draft. The letter has a .docx output, there is a post-send checklist, and the tool offers to create a matter. Two checklists are involved in total: the one that gates the drafting and the one for after the letter is sent.